**Tracking exports and imports of Claude Desktop data**

The Claude for Government service doesn't record it when a user exports Claude Desktop data to a zip file or imports one, but an agency can see these events in its own OpenTelemetry collector. That requires a configured **Telemetry endpoint**, and nothing is delivered if **Application event level (Claude Desktop)** is set to **Off**. Every export that is saved and every import that finishes then produces an entry showing who did it, which direction the data went, and how many sessions were involved. The log record to look for is `custom3p_device_transfer_completed`.